The morning after a Claude Enterprise organization switched on its HIPAA configuration, several front-end developers report that they can no longer do their coding work in the Claude Desktop app. They suspect a broken install and begin reinstalling.

An organization setting is worth checking first. Applying the HIPAA configuration can turn the Code tab of Claude Desktop off for the whole organization. If developers use the Code tab, an Owner should open **Organization settings > Claude Code** (claude.ai/admin-settings/claude-code) and make sure the **Desktop** toggle is on.

The developers can then reload Claude Desktop or sign in again. The HIPAA configuration also requires Claude Desktop v2.19675.0 or later; an older version shows an **Update required** dialog telling the developer to update to continue using the **Code** tab.